**Onboarding note for a new teammate: how our Rust service uploads files to Claude**

Welcome aboard. Your first ticket touches the upload path, so here is what you need to know about the Files API as we call it from Anthropic's Rust SDK.

You will look for a beta header in our client setup and find none. That is correct: the Rust SDK needs no beta header for files, and each file operation starts from `client.files()`.

Our reports arrive in two ways, and each has its own constructor on the `Upload` type, which is the value that describes a file to be sent. Bring it in with `use anthropic::Upload;`.

The nightly reports sit on disk. For those, `Upload::from_path` is awaited and can fail, and the media type is chained on afterwards:

```rust
let upload = Upload::from_path("report.pdf").await?.content_type("application/pdf");
```

Reports posted through our web form never reach the disk. Their contents are already in memory, so we pass the bytes first and a filename second, then set the media type with the same method:

```rust
let upload = Upload::from_bytes(bytes, "report.pdf").content_type("application/pdf");
```

Past that point the two routes merge:

```rust
let file = client.files().upload(upload).await?;
```

Keep in mind that this line only stores the file and hands back an object with an `id`. Claude has not been asked anything yet. The question is a second API call, `client.messages().create(params).await?`, whose message contains a content block referring to that `id`. When a report fails in our logs, check which of the two calls returned the error before digging further.